Two colleagues at an audiobook app disagree in a pull request. Both want many bulk Claude requests to share one novel's text, but one has glued the role sentence and the novel into a single string, and the other has put a cache marker on every block.

Anthropic's Python example of a Message Batch with prompt caching shows a third layout. Its `shared_system` value is a list of two text blocks. The short instruction comes first, and the large document that all requests share comes second:

```python
shared_system = [
    {"type": "text", "text": "You are a literary analyst."},
    {
        "type": "text",
        "text": large_document_text,  # Shared across all requests
        "cache_control": {"type": "ephemeral"}
    }
]
```

The `cache_control` field appears once, on the document block; the instruction block has none. For the audiobook app, `large_document_text` holds the novel, and each request in the batch passes `system=shared_system`.